**Q: So our team's plugin marketplace repo has gotten huge, my connection isn't great, and Claude Code gives up partway through the git clone. Any way to give it more time?**

Increase `CLAUDE_CODE_PLUGIN_GIT_TIMEOUT_MS`. This environment variable sets how long Claude Code allows for cloning or refreshing a plugin marketplace. It takes milliseconds and defaults to 120000, which is two minutes. Large repositories and slow network connections are the cases that call for a higher value. To allow five minutes:

```bash
export CLAUDE_CODE_PLUGIN_GIT_TIMEOUT_MS="300000"
claude
```

In Windows PowerShell, use `$env:CLAUDE_CODE_PLUGIN_GIT_TIMEOUT_MS = "300000"`. To keep the value for every launch, add it under the `env` key in `settings.json`.